An Office app that turns sluggish or stops responding is often dealing with a demanding file, one with very large ranges, a great many shapes or heavy formulas. Office behaves this way under any heavy task, with or without an AI assistant present. The same thing can happen while you use Claude for M365, since Claude performs its work within the Office app itself.